**After an interrupted loop, stopped calls are recorded in the existing message**

Two kinds of interruption leave a Claude async tool conversation ending in tool results: an error raised before a response is stored, and a response that stopped early and was therefore left out. Background calls may still be running then, and each needs a `failed` result to end it. Because nothing from Claude follows the last results, those ending results don't get a `user` message of their own. They are folded into the last results message. In Anthropic's Python tutorial for the Messages API, `end_running_calls` builds them and `add_results` does the merge:

```python
if unsent:
    add_results(unsent)
```